**Q: I'd like to inspect what Claude is about to do before a tool actually runs. What does my hook get to look at in the Python Agent SDK?**

Use the `PreToolUse` event, which is called before tool execution. In `claude-agent-sdk` its input type is `PreToolUseHookInput`, and beyond the shared base fields such as `session_id` it describes the pending call with three required fields. `tool_name` is a `str` naming the tool about to be executed. `tool_input` is a `dict[str, Any]` holding the input parameters for that tool. `tool_use_id` is a `str` that uniquely identifies this particular tool use.

```python
def describe_pending_call(hook_input):
    name = hook_input["tool_name"]
    params = hook_input["tool_input"]
    call_id = hook_input["tool_use_id"]
    return f"{call_id}: {name} {params}"
```

This type has no `tool_response` field, since the tool hasn't executed yet.